**Q: Are agent proxy rules just for web traffic? We have database and SSH connections too, and I want my Compliance API parser to cope with whatever shows up.**

They cover more than HTTP. An agent proxy rule decides what happens to a session's outbound requests that match it, and the `ccr_agent_proxy_rule_created` activity in `GET /v1/compliance/activities` has a `protocol` field giving the kind of connection the rule applies to. The field takes one of six values: `"http"`, `"mysql"`, `"postgres"`, `"ssh"`, `"tcp"` or `"unspecified"`. A rule for your database connections could appear as `"mysql"` or `"postgres"`, and one for SSH as `"ssh"`. Have the parser accept `"tcp"` and `"unspecified"` too.